The month-end close at Amara's company follows a written procedure that needs the ledger system and the expense system. Her agent runs that procedure once a month, yet both integrations sit connected during every unrelated chat. She considered a hand-kept table mapping procedures to integrations.

Combining agent skills with dynamic server management in the Model Context Protocol (MCP) handles this more directly. Dynamic server management means the host application connects to MCP servers only when they are needed, not all at startup. With agent skills in the picture, a skill file can declare which MCP servers it needs, and the host connects those servers only when that skill is invoked.

Amara would package the close procedure as a skill and declare the ledger and expense servers in its skill file. Her host would leave both unconnected until the month-end skill is invoked.